**Reading the file-size bands for Claude for M365**

Claude for M365 comes with rough size bands for Excel workbooks and PowerPoint decks. Interpreting them requires knowing what is counted and what "risk" means.

**The signal.** Claude for M365 detects an Office crash, a force quit, or a reload when a session ends with a step that never finished. Usage shows that this ending is more common in sessions with larger files. Those sessions also last longer.

**The measures.** Excel files are sized by total used cells, added across all sheets. PowerPoint files are sized by slide count.

| Band | Excel (total used cells) | PowerPoint (slides) |
| - | - | - |
| Works well | Under 1 million | Under 100 |
| Higher risk, so narrow your requests | 1 to 5 million | 100 to 199 |
| Use at your own risk | Over 5 million | 200 or more |

**Applying the table.** A workbook with four sheets of 400,000 used cells each totals 1.6 million and lands in the middle band, even though no sheet approaches 1 million alone. A 60-slide deck is in the range that works well, a 150-slide deck calls for narrower requests, and a 240-slide deck is in the top band.

**The caveat.** The bands are directional: they show which way risk moves and are not measured values. Risk rises steadily as files grow, with no sharp threshold at any boundary. A workbook just under 1 million cells and one just over it are therefore not separated by a sudden change, and the numbers should be treated as guides.